**Training, retention and oversight for privileged legal material**

Whether content is used for training, how long it is kept and who holds responsibility all matter when lawyers handle privileged material. By default, Anthropic does not train on customer content under its Team and Enterprise plans, and the retention period is set by Enterprise admins. Work and judgment remain under a lawyer's control. These statements appear on Anthropic's Claude for legal teams page under the heading "Built for privileged work."